Your application's OpenTelemetry setup decides two things about requests made through the Anthropic SDK. The sampler determines the sampled flag, and the propagator writes the trace header that the Claude API reads to link its spans to yours. Because that header is the W3C `traceparent`, a service that propagates context in a different format, B3 being one example, must also add the W3C trace context propagator.